Having no connected tools does not stop an owner from getting a report, because the CSV path counts as a first-class mode. An owner who already defined a report is not questioned about it again, as Claude looks in `saved_reports.md` before every run. Nor does Claude request permission to pull data once the skill has been invoked. All three prohibitions appear in the "what not to do" list of the report-builder skill in Anthropic's Small Business plugin.